**Handling a `tool_use` response from the Claude Messages API**

A `tool_use` response asks your code to run a client tool. Handle it in three steps:

1. Extract `name`, `id` and `input` from the `tool_use` block.
2. Run the tool in your code base that corresponds to that name.
3. Send a new request with two added messages: an `assistant` message holding the response's `content` unchanged, and a `user` message with a `tool_result` for each `tool_use` block.

In this Python code, `run_tool` is your own function returning a string, and `messages` is the conversation history:

```python
tool_results = [
    {"type": "tool_result", "tool_use_id": b.id, "content": run_tool(b.name, b.input)}
    for b in response.content
    if b.type == "tool_use"
]
messages.append({"role": "assistant", "content": response.content})
messages.append({"role": "user", "content": tool_results})
```